A platform administrator wants engineers to trigger the company's build-and-deploy pipeline from an AI assistant. The pipeline already has an API that starts runs, and she is deciding how a Model Context Protocol (MCP) server should sit in front of it.

MCP tasks were proposed with this kind of server in mind. SEP-1686, created on 2025-10-20, called the inability to check status or fetch results later particularly relevant for servers that abstract existing workflow-based APIs, naming AWS Step Functions, Workflows for Google Cloud, and APIs representing CI/CD pipelines. A task augments a request such as a tool call and has a task ID for querying state and results, up to a server-defined duration after completion. Since tasks were experimental in the `2025-11-25` specification and the draft moves them to the `io.modelcontextprotocol/tasks` extension, she should take requirements from the current specification.